Where is Claude Fable 5.2 documented in detail? In the same place as Claude Mythos 5.2, at https://www.anthropic.com/document/claude-fable-5-2-mythos-5-2-system-card. Note the `/document/` part of that path, and note that Fable comes before Mythos in the address. A reader interested in only one of the two models still opens this shared document, which the Claude Platform documentation calls the Claude Fable 5.2 and Mythos 5.2 System Card.